**Memory tool: subsequent sessions and the end-of-session update**

Subsequent sessions, in the multisession software development pattern for the Claude API's memory tool, are all the sessions that follow the first one, which created the memory files. Each opens by reading those files. Doing so restores the project state without exploring the code base again or retracing earlier decisions. The closing step is the end-of-session update: before the session ends, it writes what was completed and what remains into the progress log, giving the next session an accurate starting point.